**Status codes on `sessions.events.send`: raise, wait or give up?**

*Experienced with the Claude API, newer to Managed Agents. Python. What's the policy per status when sending an event fails?*

Anthropic's Python reference loop for custom tools sorts an `APIError` into three groups. It raises on 401 and 403. It retries every 10 seconds on 408, 409, 429, any 5xx, or an error with no status code, which it treats as 500. Any other status below 500 makes it drop the event, because a retry can't change that answer, as when the session was archived.

```python
except APIError as error:
    status = getattr(error, "status_code", None) or 500
    if status in (401, 403):
        raise
    if status < 500 and status not in (408, 409, 429):
        return  # drop the event
    await asyncio.sleep(10)  # then send again
```

This handler sits inside a `while True` around the send call.